Earlier Claude models, those before Claude 4.5, are stricter about the arithmetic of a request. If the input tokens and the `max_tokens` value together are more than the context window can hold, the Claude API answers with a validation error. Claude 4.5 models and newer accept such a request and end with the `model_context_window_exceeded` stop reason only when output reaches the limit. To get that newer behavior from an earlier model, opt in with the beta header `model-context-window-exceeded-2025-08-26`.